**Finding decisions and updates in team discussions**

Surfacing a decision, following updates on a project or catching up on what colleagues have been talking about are tasks Claude can handle by searching a team's conversations. It looks through meeting summaries, channel discussions and chats to do so. Those conversations live in Microsoft Teams, and Claude's access to them comes from Anthropic's Microsoft 365 connector, introduced on October 16, 2025.